**Q: Artifact IDs in the Compliance API's Code Artifacts list are UUIDs, right? I was going to type the column that way.**

They aren't UUIDs. In a response from List Code Artifacts (`GET /v1/compliance/apps/code/artifacts`), the Artifact's `id` is a tagged ID, a string that begins with a prefix. In Anthropic's example response the prefix is `cart_`. The UUID-shaped value in that record is `organization_uuid`, which names the organization that the Artifact belongs to. These are the two fields side by side:

```json
{
  "id": "cart_01Tu9VwXyZaBcDeFgHiJkLmN",
  "organization_uuid": "a1b2c3d4-e5f6-4789-a012-3456789abcde"
}
```

Store `id` as a string. Results are sorted by this identifier rather than by creation time, and `id` is also the field to dedupe on when you run incremental exports with overlapping time windows.